An archivist on a Linux server saves disk space by giving the same file two names in two directories. One directory is open to a sandboxed script; the other holds the master copies. He asks whether the masters are safe from edits.

Not if the second name already exists. Anthropic Sandbox Runtime (srt) limits writes to the paths in `allowWrite`, but a hard link is a second name for the file itself, not a pointer that gets followed. On Linux, a file outside the allowed write paths that already has a hard link inside one can be written through that link. A sandboxed command cannot create such a link, so the exposure comes only from links that were already there, like his. On macOS, srt promises nothing for such a file.